Residents using a city's permit-help assistant report a leftover fragment, such as half a sentence about fence heights, sitting above the finished answer. It appears whenever one model refused and another model stepped in.

The fragment is the incomplete block of the refused response, the block that was still being written when the refusal came. With Resumable Messages (beta on the Claude API, header `resumption-2026-10-08`), the app should remove it from the display on both handoff paths.

- **Token retry.** The client resends the request with `resumption.token` to another model. That model never sees the incomplete block.
- **Server-side fallback.** The request lists `fallbacks`. The complete blocks of the model that refused stay in `content`, but an incomplete block doesn't.

In a stream with server-side fallback, the block to leave out is the one that closes with `incomplete: true`.